`client.beta.memory_stores.memories.create` addresses a new memory by its `path` inside a Claude Managed Agents memory store (public beta). A memory is one text file in a store that persists across sessions. The Python call succeeds when the path is free. When a memory already exists at that path, the response is `409` with `memory_path_conflict_error`, and the error includes `conflicting_memory_id`, the ID of the memory occupying the path.

```python
# store is an existing memory store.
# Returns 409 if /preferences/formatting.md already holds a memory.
client.beta.memory_stores.memories.create(
    store.id,
    path="/preferences/formatting.md",
    content="Always use tabs, not spaces.",
)
```